Seven separate lines make up the cost of a make-to-order quote in the Claude for Manufacturing plugin from Anthropic. Material, labor, and machine and burden come first. Setup, outside processing done by vendors, and tooling follow, and margin is applied on top as the seventh. This seven-line structure is called the cost buildup, and it is defined in `reference/cost-buildup.md` of the plugin's `quote-build` skill.